**My board has very little RAM. Am I right that I can write a Hardware Buddy folder push out piece by piece instead of holding each file in memory?**

Yes. Folder push, the way the Claude desktop app streams a folder dropped on its Hardware Buddy window to your device, is sequential. The desktop base64-encodes each chunk and waits for your ack before it sends the next message. Your firmware decodes the chunk, appends it to the file it is writing, and acks, so whole files never need to be buffered. As for what arrives, the desktop sends every regular file in the folder. It does not recurse into subfolders, and it skips dotfiles.